**`--keep-data` for `claude plugin uninstall`**

`--keep-data` is an option of Claude Code's `claude plugin uninstall` shell command, and it is one of the cases in which a plugin's persistent data directory is kept. It matters because of the default: when you uninstall a plugin's only remaining installation, Claude Code deletes that persistent data directory along with it.

```bash
claude plugin uninstall <plugin> --scope <scope> --keep-data
```